**The cost of keeping members on a known version**

Separating upload from release comes with a permanent obligation. Once a plugin is pinned, uploads are stored but not served, unpinning is impossible, and every build meant for members needs an explicit promotion. In release-pipeline setup, the step follows a scan check: proceed on a `content_scan` that is `null` or `completed` with `pass` or `warn`, and resolve other results first. Naming the currently served version is fine, and the pin then counts as set through the API, whatever set it before. The Claude Enterprise Plugins API field that does this is `served_version_id`.